Noah's MCP client works with one login provider and fails with another. He guessed the first provider's endpoint addresses and typed them into his code, and the second provider does not match his guesses.

The MCP authorization flow (specification version 2026-07-28, HTTP-based transports) has a discovery step for this. Once the client has chosen an authorization server from the MCP server's Protected Resource Metadata, it sends a GET request to the authorization server's metadata endpoint, trying the OAuth 2.0 and OpenID Connect discovery endpoints in priority order. The returned metadata is how the client learns the endpoints and supported capabilities. This step comes before client registration in the flow. Authorization servers MUST offer at least one of the two mechanisms, OAuth 2.0 Authorization Server Metadata (RFC 8414) or OpenID Connect Discovery 1.0, so clients MUST support both.